Raising the goal, in the siege skill of the math-proof plugin for Claude Code, means replacing an established [GOAL] claim with a more significant statement. Once the [GOAL] claim is established, the judge that directs the rounds either concludes or raises, and never does both in one step. A raise need not wait for the audits of the proved result. The step that raises writes no DONE file (`DIR/round{r}_DONE.md`, the file that marks a conclusion), since a raised goal is settled by a wave of queries and not by concluding.